A university research-computing admin keeps six always-on machines for coding sessions, with no autoscaler in front of them. His director wants to know how fast new sessions are arriving.

The machines form a fixed fleet in a Claude Code self-hosted environment, a public beta on Team and Enterprise plans. Without the on-demand orchestrator there are no `orchestrator_*` metrics, so throughput has to come from the runners, the processes that execute cloud sessions. Provided they outlive their sessions, with `--drain-grace-sec` above `0`, this query fits:

```text
sum(rate(claude_code_self_hosted_runner_sessions_started_total[5m]))
```

The condition matters. On a one-shot fleet (`--capacity 1` with the default `--drain-grace-sec 0`), each runner exits right after its session, and this series suffers the same scrape-window problem as the end-of-session counters. If the admin's fleet were configured that way, he should rely on the queued-sessions count instead.